`refuseIfBusy` was added to `Query.reloadPlugins()` in version 0.3.325 of the Claude Agent SDK for TypeScript. `Query.reloadPlugins()` reloads a session's plugins, and `refuseIfBusy` lets the host, meaning the application that runs the session through the SDK, have that reload refused while the session is busy. It suits a host that does not want plugins reloaded in the middle of work.